Three drive tools (`drive_delete`, `drive_organize`, `drive_tree`), two edit tools (`edit_apply`, `edit_read`), and the tools `ask_expert`, `export`, and `file_list` make up a group of eight. They are what remains of one Claude plugin's tool list once its four brand tools and twelve canvas tools are set aside. That tool list belongs to Moda - Slides and Designs in the Claude marketplace.